**Did the grader see the whole notebook?**

Professor Adeyemi's statistics course uses a feedback agent built on the TypeScript Agent SDK to look over student notebooks. One student submitted an enormous notebook, and the feedback never mentioned the final analysis. The teaching assistant who maintains the app wants a warning whenever Claude was handed only a portion of a submission.

The `Read` tool reports this in the `"notebook"` variant of its `FileReadOutput`. The variant's `file` object holds `filePath` and `cells`, plus an optional `part` field. `part` is set when `cells` holds only some of a notebook too large to read whole, and it contains two numbers, `firstCell` and `totalCells`. The assistant checks for `part` and flags those submissions for a manual look.

```typescript
import type { FileReadOutput } from "@anthropic-ai/claude-agent-sdk/sdk-tools";

function flagPartial(out: FileReadOutput) {
  if (out.type === "notebook" && out.file.part) {
    console.log(`${out.file.cells.length} of ${out.file.part.totalCells} cells`);
  }
}
```